Removing web search and web fetch from an agent doesn't require dropping the prebuilt toolset in Claude Managed Agents (beta). The toolset entry stays in `tools`, and each unwanted tool is listed by name with `"enabled": False`. In the Python SDK, where `client` is an `Anthropic()` instance:

```python
agent = client.beta.agents.create(
    name="Coding Assistant",
    model="claude-opus-5-6",
    system="You are a helpful coding assistant.",
    tools=[
        {
            "type": "agent_toolset_20260401",
            "configs": [
                {"name": "web_search", "enabled": False},
                {"name": "web_fetch", "enabled": False},
            ],
        },
    ],
)
```

The list holding these per-tool switches is called `configs`.